**The `config` export of an action template**

`config` is the `ActionTemplate` object exported by each action template in Anthropic's Email Agent Demo. It has a kebab-case, user-specific `id`, a `name` for UI display, a `description`, an optional emoji `icon` and a `parameterSchema`. Each schema property has a type (string, number or boolean), a description, and optional `enum` and `default` values. A `required` list names the mandatory parameters. The types come from `"../types"`.

```typescript
import type { ActionTemplate, ActionContext, ActionResult } from "../types";

export const config: ActionTemplate = {
  id: "unique_action_id",
  name: "Human Readable Name",
  description: "What this action does",
  icon: "📨",
  parameterSchema: {
    type: "object",
    properties: {
      paramName: {
        type: "string",
        description: "Parameter description",
        enum: ["option1", "option2"],
        default: "defaultValue"
      }
    },
    required: ["paramName"]
  }
};
```